**What `read_manual` saved in the Claude Cookbook**

The `read_manual` tool, a custom tool for looking up one section of an underwriting manual, was the first prefix-trimming step in the Claude Cookbook's cost optimization guide, published August 9, 2026. The insurance claims agent in that guide began with the ~11K-token manual embedded in its system prompt, and its prefix (the system prompt, tools and opening message sent on the Claude API) measured 13,462 tokens. After the manual moved behind the tool and a short system prompt replaced the long one, the count was 2,517 tokens, a saving of 10,945.